**Someone told me that every lender using Inscribe's AI agents sees 70 times more output. Can I expect that as the typical result?**

No, the 70x figure comes from a single client example, and Anthropic's case study on Inscribe labels it that way. A representative of a leading fintech client said: "We've increased our loan application processing capacity by 70 times without adding headcount with Inscribe's AI Risk Agents." Those agents are Inscribe's Claude-powered tools for automating fraud detection, document verification, and risk analysis. The claim is therefore the client's own, it concerns loan application processing capacity, and it describes one company's experience. The same representative called the change "transformative for our business growth and customer satisfaction."